**How do I attach a PDF to a Claude API message in Go? I can't find a separate constructor for each document kind.**

One constructor covers them all. In the Anthropic Go SDK, `anthropic.NewDocumentBlock` is a generic helper that takes any document source type, whether that is base64 PDF data, a PDF at a URL or plain text. You hand it a source struct, and it returns a content block for a user message:

```go
anthropic.NewDocumentBlock(anthropic.Base64PDFSourceParam{Data: b64})
```

Here `b64` is the base64-encoded PDF. The struct literal has no `MediaType` or `Type` field because both are set automatically, so you only supply the data or the URL.